Noor leads support engineering at a travel booking site. Her team's Claude setup includes a set of add-ons, and she wants a script to check which ones are attached and then change the set. She expects `add` and `remove` calls and finds neither.

In Claude Tag, those add-ons are a bundle's plugins. The Anthropic TypeScript SDK exposes them through the beta resource `client.beta.organization.claudeTag.bundles.plugins`, which has exactly two methods. `retrieve` reads the plugins with GET on `/v1/organizations/claude_tag/bundles/{bundle_id}/plugins`, and `update` changes them with POST on the same path. Each takes the bundle's ID first and the request parameters second.

```typescript
const now = await client.beta.organization.claudeTag.bundles.plugins.retrieve(bundleID, { ...params });
const next = await client.beta.organization.claudeTag.bundles.plugins.update(bundleID, { ...params });
```

Both calls return `BetaClaudeTagBundlePlugins`, so any change Noor makes goes through `update`.